**Q: My work PC doesn't give me admin rights. Does that mean I can't have the Claude app on Windows at all?**

You can still install Claude Desktop for Windows without admin access, but Claude Cowork on desktop will not be available in that installation. An individual install with full feature support, Cowork included, needs administrator privileges. During that install, Windows shows a UAC prompt (the User Account Control dialog that asks for administrator approval), and it has to be approved.

That leaves two outcomes with the user-friendly installer from the download page. With administrator approval you get Claude Desktop and all its features. Without approval you get Claude Desktop minus Cowork. If Cowork matters for your work, ask someone with admin rights to approve the installation.